**Is tool search or the advisor tool off limits once a Claude request goes into a batch?**

Neither one is excluded. Requests submitted through Claude's Message Batches API, which processes Messages requests asynchronously, can use every server tool. The complete set is:

- web search
- web fetch
- code execution
- MCP connectors
- advisor
- tool search

A batch worker executes these tools in the same server-side agentic loop that the synchronous Messages API runs. Plan for two behaviors. A result can return with `stop_reason: "pause_turn"`, meaning that the turn is incomplete and needs a follow-up request to continue. Also, `web_search` is throttled per organization, so very large web-search batches might take longer to complete.